**My `sk-ant-admin...` key should be able to do everything in the Claude Admin API, right? I'm planning to invite members and set up federation rules with it.**

Both of those tasks call for a different credential. A Console Admin API key (the `sk-ant-admin...` kind) is valid for the Admin API, but three groups of endpoints accept nothing except an access token with the `org:admin` scope: service accounts, federation issuers, and federation rules.

Inviting a member falls under a related rule. In a Claude Console organization it counts as a sensitive action, and by default sensitive actions also accept only an `org:admin` access token. For your plan, obtain that token, which requires the admin role if you are a user, and send it in the `authorization: Bearer` header.